Private access, internet access, digital experience, the client connector, the attack surface and analytics each correspond to a product on the Zscaler cloud security platform. In that order, the products are ZPA, ZIA, ZDX, ZCC, EASM and Z-Insights. All six fall within the reach of a single Claude marketplace listing, the Zscaler plugin, which is for managing that platform.